# Decision guide: which Claude Code feature fits the moment?

Four common situations in daily development each have a matching move in Claude Code.

## The problem is hard and a wrong answer is expensive

Choose `/effort max`, typed before you describe the problem. It pushes reasoning depth as high as the scale goes. The trade is time: Claude works longer and explores more branches, and the result is more likely to hold up under scrutiny. A bug that has beaten you twice qualifies. Save the setting for cases of that kind.

## A command will take minutes

Choose background execution for builds, test suites and dev servers, so that you can keep working with Claude while the command runs. You must ask for it in explicit terms.

| You say | What you have asked for |
| --- | --- |
| "run the tests" | A test run, with no request for the background |
| "run the tests in the background" | A test run that lets the conversation continue |

## You are about to build a custom command

Choose `/plugin` first. Skills, which are reusable prompts run as slash commands, are bundled and shared as plugins. The `/plugin` command shows what is available and installs it in one step. If you were planning a `/deploy` command, five minutes of browsing can save an hour of building something that already exists.

## A colleague's pull request is waiting for you

Choose a guided read. Paste the URL of the pull request into Claude Code and ask Claude to walk you through the diff, which is the set of changes the pull request makes.